**Sonnet 5's auto-compact window in Claude Code**

Sonnet 5's default auto-compact window, which determines the token count at which Claude Code compacts a session automatically, changed in version 2.1.247. The default is now the model's full 1M context. As a result, Sonnet 5 sessions on the 1M window auto-compact at about 967K tokens, where they previously did so at about 934K.